Has Anthropic informed you that your end customers apply for zero data retention (ZDR) from a link your platform gives them? For platforms that received that message, the link in question is the Verification Portal enrollment link, created for the end customer's user profile on Claude Platform. ZDR is handled separately in two respects: the conditions are specific to ZDR, and so is the field that reports its status.